A freelance developer named Tomasz has agreed to build support tooling for a travel agency, and he wants to know which parts of the Zoom plugin for Claude to lean on before he writes any code.

The plugin's Contact Center Integration use case, in the anthropics/knowledge-work-plugins repository, names four skills for Zoom Contact Center work:

- `contact-center` is the primary skill.
- `zoom-apps-sdk` covers Contact Center apps that run in the Zoom client.
- `zoom-rest-api` covers automation through the Contact Center API.
- `zoom-oauth` covers authorization patterns.

Tomasz begins with `contact-center`, since the guide marks it as primary. For the agent-facing panel inside the Zoom client he turns to `zoom-apps-sdk`, for API automation to `zoom-rest-api`, and for authorization questions to `zoom-oauth`.